`fields` and `divider` are layout components of a Zoom Team Chat message card, both documented in the Zoom plugin's message card reference in Anthropic's knowledge-work-plugins repository. The `fields` component displays key-value pairs in columns, taking them from an `items` array of objects with `key` and `value`. The `divider` component draws a horizontal line separator and is written with its `type` alone.

```javascript
{
  "type": "fields",
  "items": [
    { "key": "Status", "value": "Active" },
    { "key": "Priority", "value": "High" },
    { "key": "Assignee", "value": "John Doe" }
  ]
}
```

```javascript
{ "type": "divider" }
```